The Scenario field in Chronograph company metrics is the route by which one agent in the Chronograph GP plugin for Claude compares a portfolio company's actuals to its plan. Companies found to be off plan are flagged. The listing in the Claude marketplace calls this the budget vs. actuals agent and gives its identifier as `chronograph-budget-vs-actuals-variance`.